**How to turn on and try file creation in Claude (Free, Pro, Max and Ultra plans)**

On the Free, Pro, Max and Ultra plans, Claude's code execution and file creation, the feature that runs code in a chat to build downloadable files, is enabled by default. Network access is enabled as well, which allows Claude to install packages from approved sources. These steps show where the switches are and how to make a first request.

**On the web or Claude Desktop**

1. Open Settings > Capabilities.
2. Toggle Code execution and file creation on. In the updated Settings layout, the toggle is called Create and edit files.
3. To give Claude access to external data sources, toggle Allow network egress on. Egress means outbound network traffic.

**On Claude for iOS or Android**

1. Open the side menu.
2. Tap the gear, or your initials or photo, to open Settings.
3. Select "Capabilities".
4. Toggle Code execution and file creation on or off.

**Making a first request**

Describe what you need in a message. "Create an Excel spreadsheet to track monthly expenses" is enough to get a file, and so is "Convert this document into a PowerPoint presentation." Begin with simple tasks like these to learn what Claude can do, then move on to more complex workflows. Specific requests work best, so state the structure, content and formatting you want. Check each file when it arrives, because the output may need review and refinement before it meets your exact requirements.